`room:write:admin` reaches beyond the rooms themselves, according to the classic OAuth scopes reference in the Zoom plugin's oauth skill (anthropics/knowledge-work-plugins). The scope covers Digital Signage management: content items, folders, URLs, image or video files, library playlists and the rooms they are published to, and E911 digital signage. It also covers folders and content in the Zoom Rooms background image library. For calendar services, it allows adding or deleting calendar resources, deleting a calendar service, and starting the calendar service sync process.